A new engineer inherits a piano-practice coaching app in which the Python client is a bare `Anthropic()`, with no tracing options and no related environment variables. The app does register an OpenTelemetry tracer provider at startup, and he needs to tell his lead what is being recorded.

The Anthropic SDK's defaults answer that. Spans, the trace records for each request, are on, and they go to the tracer provider the application registered. Propagation is on too, so trace context and baggage headers travel with requests. The content mode is `metadata_only`, which means prompts and responses stay out of the spans. No conversation ID is set, so nothing links separate calls into one conversation. The content limit stands at 0.75 MB per span, and `traces.max_content_bytes` or `ANTHROPIC_OPEN_TELEMETRY_TRACES_MAX_CONTENT_BYTES` changes it.